Twelve to 18 months is how long insurers have historically needed to embed a new regulatory rule, measured across the industry. Bill Pieroni, an executive at DXC Technology, said of his company's experience that "stuff that took months now is days." Behind that change, according to Anthropic's customer story on DXC, is Claude, which takes in complex legislation for DXC within seconds to minutes.